# Porting a Claude Agent SDK message handler from Python to TypeScript

Both Claude Agent SDKs stream the same core messages from the agent loop, but the code that inspects them differs in several places.

The Python original tests classes imported from `claude_agent_sdk`:

```python
async for message in query(prompt="Summarize this project"):
    if isinstance(message, AssistantMessage):
        for block in message.content:
            if isinstance(block, ToolUseBlock):
                print(f"Tool call: {block.name}")
```

The TypeScript version, using `@anthropic-ai/claude-agent-sdk`, compares strings:

```typescript
for await (const message of query({ prompt: "Summarize this project" })) {
  if (message.type === "assistant") {
    for (const block of message.message.content) {
      if (block.type === "tool_use") {
        console.log(`Tool call: ${block.name}`);
      }
    }
  }
}
```

| Check | Python | TypeScript |
| :- | :- | :- |
| Assistant message | `isinstance(message, AssistantMessage)` | `message.type === "assistant"` |
| Result message | `isinstance(message, ResultMessage)` | `message.type === "result"` |
| Text block, read `block.text` | `isinstance(block, TextBlock)` | `block.type === "text"` |
| Tool call, read `block.name` | `isinstance(block, ToolUseBlock)` | `block.type === "tool_use"` |
| Content blocks | `message.content` | `message.message.content` |

The last row is the one that a line-by-line translation gets wrong. TypeScript nests the raw API message under a `.message` field, and it does so for `UserMessage` as well as `AssistantMessage`. Code that reads tool results from user messages needs the same extra step.

System messages, which report session lifecycle events, need attention too. `SystemMessage` separates its events through a `subtype` field. In TypeScript, only `"init"` is a subtype of `SDKSystemMessage`. The events `"compact_boundary"`, `"informational"` and `"worker_shutting_down"` each have their own type within `SDKMessage`, the union of the message types that the SDK yields. A ported handler for those three events should not be written against `SDKSystemMessage`.